**My overnight job sends thousands of Claude requests through the Message Batches API, all with the same long system prompt. If I add `cache_control`, will everything after the first request read from the cache?**

You can't count on that. Prompt caching, which lets the Claude API resume from a prompt prefix it has already processed, does work with Message Batches API requests, so adding `cache_control` is valid. Cache hits in a batch, however, are provided only on a best-effort basis. Batch requests are asynchronous, and they can be processed concurrently and in any order, so there is no guaranteed "first" request that fills the cache for the others. To see what happened, check `cache_read_input_tokens` and `cache_creation_input_tokens` in the usage of each response. The 1-hour cache can help improve your hits.